A hobbyist is writing a mod for Claude Code that displays log output. Some lines are far wider than the panel and some entries run to many lines, so he has been trimming strings by hand before handing them to the mod's `Box` and `Text` elements.

Claude Code 2.1.326 (November 16, 2026) added three layout options for mods, and each belongs to a specific element:

- On `Box`: `overflowX="scroll"`
- On `Text`: `maxLines`
- On `Text`: `wrap="clip"`

For the wide content, the option to reach for is `overflowX="scroll"` on the surrounding `Box`. For the long entries, `maxLines` and `wrap="clip"` go on the `Text`. Since all three arrived in 2.1.326, he should run `claude --version` to confirm that his installation includes them before rewriting the mod.